At month end, a staff accountant has two chores waiting. She has to check the bank's statements for anything that does not match, and she has to compare a budget kept outside the accounting system with what the company really spent. Campfire, an accounting software provider for high-growth tech companies, integrated Claude to power a capability for each.

The first is automated bank reconciliation, which parses bank statements and identifies discrepancies. The second is intelligent data integration, which merges external data with Campfire records for tasks like budget vs. actual analysis, the comparison of planned figures with real ones. Anthropic's case study of Campfire lists both among the key Claude-powered capabilities of the platform, next to the Ember AI chat interface.